**`chunkedUploadToS3` in the Zoom plugin**

`chunkedUploadToS3` is the function offered for very large Zoom recordings in the Recording Download Pipeline of the partner-built Zoom plugin (anthropics/knowledge-work-plugins). It gives the `Upload` class from `@aws-sdk/lib-storage` two options: `queueSize`, the number of concurrent part uploads, set to 4, and `partSize`, set to 10 MB. Progress is logged from the `httpUploadProgress` event.

```javascript
const upload = new Upload({
  client: s3,
  params: {
    Bucket: 'your-bucket',
    Key: key,
    Body: stream
  },
  queueSize: 4,              // Concurrent part uploads
  partSize: 10 * 1024 * 1024 // 10MB parts
});
```